# Code review: a confirmation gate on an eager tool runner

The change under review uses the Anthropic Python SDK tool runner with `stream=True` and `run_tools_eagerly=True`, which runs each tool as soon as its call is fully written. `confirm` is the application's own approval prompt.

```python
for stream in runner:
    for event in stream:
        print(event)

    held = runner.deferred_tool_calls
    if held and not confirm(held):
        break

final = runner.until_done()
```

**Comment 1: nothing is deferred.** `runner.deferred_tool_calls` lists held calls, but this loop never passes `delete_file` to `runner.defer_tool_call()`, so the deletion runs during streaming. Hold the call when its block first appears, while it has not run yet:

```python
    for event in stream:
        if event.type == "content_block_start" and event.content_block.type == "tool_use":
            if event.content_block.name == "delete_file":
                runner.defer_tool_call(event.content_block)
```

**Comment 2: the read is well placed.** `deferred_tool_calls` should be read after the stream ends, as it is here. A deferred call stays held until the loop body ends, and `break` exits without running it.

**Comment 3: the last line undoes the refusal.** `until_done()` runs a call that was held when the loop was left early, and so does a runner given the beta `resumption` token. The call gets an error result only from a new runner on the same message thread. One exception applies: if the reply stopped at `max_tokens` or `server_timeout`, `until_done()` merely stops holding the call, and the next runner on the thread runs it. Do not call `until_done()` after a refusal.

**Comment 4: if browser or computer actions are added.** Such toolset calls also run mid-stream, with the toolset's `confirm` still asked first. Holding one makes the same toolset's later calls in that reply wait until the loop body ends, and a failure means those later calls never run.